Kwame publishes open-source agent playbooks through a Model Context Protocol (MCP) server. The header of each main file includes a `license` line, and he wants client apps to see it on the resource itself. His workaround of appending the licence to the description text looks messy.

SEP-2640, the MCP Skills Extension (created 2026-04-23, status Final), gives such values a place. A skill is a directory whose `SKILL.md` starts with YAML frontmatter. The resource's `name` and `description` SHOULD come from the frontmatter fields of the same names, and servers MAY expose additional frontmatter fields through the resource's `_meta` object. This is optional.

When `_meta` keys are used for skill resources, implementations SHOULD use this reverse-domain prefix:

```
io.modelcontextprotocol.skills/
```

Kwame can restore the original description and expose the `license` value in `_meta` under a key that begins with that prefix.